**I reported a flaw in Anthropic's Rust SDK and want to blog about it. I've heard I have to sit on it for a full 90 days no matter what. True?**

Not quite. The security policy of the Anthropic SDK for Rust (anthropics/anthropic-sdk-rust) follows coordinated disclosure, which here means that Anthropic publishes a security advisory on GitHub after a fix is available, and reporters hold off going public in the meantime. Reporters are asked to refrain from public disclosure until a fix has been released or 90 days have passed from the initial report, whichever comes first. If the fix ships before day 90, the wait ends at the release. If no fix has shipped, it ends 90 days after your initial report.